# Worked example: reading `processed_at` in Managed Agents events on Amazon Bedrock

A developer exports the history of a beta Managed Agents session on Amazon Bedrock with `GET /anthropic/v1/sessions/{session_id}/events`. The endpoint sorts on `processed_at` and compares its `created_at[...]` filters against it, but event types treat the field differently.

**`agent.thinking`.** The timestamp says when the thinking was produced. The export has nothing else to record beyond `type` and `id`, because this event only signals forward progress through extended thinking and contains no content.

**`agent.thread_context_compacted`.** This event shows that the context was summarized during the session, and the timestamp is when that compaction was processed.

**`system.message`.** The key is absent while the event is queued. This is a system message added mid-conversation as a `role: "system"` turn, with text-only blocks whose `text` has at least 1 character.

**`agent.mcp_tool_result`.** A queued result has a null value instead of a missing key. The export also keeps `content`, `is_error` and `mcp_tool_use_id`, which links the result to its `agent.mcp_tool_use` event.

One Python expression covers both the missing and the null case:

```python
when = event.get("processed_at") or "queued"
```

**`user.define_outcome`.** The schema gives this type a third rule: the value is the arrival time for as long as the outcome waits, and then becomes the time of server processing, so having a timestamp would not prove that processing took place. The event's `outcome_id` is a server-generated `outc_` ID used by `span.outcome_evaluation_*` events and by the session's `outcome_evaluations` list. Amazon Bedrock does not support outcomes, however, and answers a request that sends this event with a 400 error.